**There's a chat in my Compliance API listing with a `deleted_at` value. It's listed, so I can still pull the messages, yes?**

No, the listing outlives the content. When a user deletes a chat in claude.ai, the Compliance API keeps listing the chat with `deleted_at` populated, but it no longer includes the chat's content.

Treat a populated `deleted_at` as the signal that only the listing entry remains. If you need chat content after users delete it, export it to your own archive as you ingest it, because the Compliance API cannot return content that has already been deleted. The chat endpoints serve Claude Enterprise data only.